**Q: I'm fairly new to our company's Claude Enterprise account. A colleague told me to open Customize in the sidebar to look at skills and connectors, but I can't find it anywhere. Where did it go?**

Customize has been replaced by the Plugins page. According to Anthropic's Claude changelog entry of December 7, 2026, the Plugins page takes the place of Customize in the sidebar on Claude Enterprise plans. Look for that page instead. Skills and connectors now appear there as plugins, so Enterprise members find both kinds of addition on the same single page, with their own plugins listed first.